Writing the deploy pipeline for a fitness app's workout-plan agents, a developer has to choose which Helm version the build image carries. A trial with Helm 4.1.0 installed everything on the Google Kubernetes Engine (GKE) cluster, so that version looks safe to pin.

The trial proves less than it appears to. For self-hosted Claude Managed Agents on GKE 1.36.3-gke.1767000 or later, avoid Helm 4.0.0 through 4.1.0. With those versions, the sandbox chart (`cma-sandboxes`, which runs the dispatcher and the sandbox pods) installs but can refuse a later `helm upgrade`. The trouble would surface only when the team applies a change, with a command like this one:

```bash
helm upgrade cma kubernetes/chart --namespace cma -f cma-values.yaml --wait
```

Version 4.1.0 is inside the range, so the developer should pin a Helm version outside it before the first real install.